**Fitting valuation weights to the company and the market**

A growth company calls for more weight on discounted cash flow (DCF), while a mature one calls for more weight on trading comps, the multiples of similar public companies. DCF also gains weight when the analyst trusts the forecasts more. Precedent M&A transactions count for more if the company is in play or the industry is consolidating, and the reliability of comps depends on whether the market is bullish or bearish. Forecast confidence, market conditions, M&A likelihood and company maturity are the four weighting factors in the initiating-coverage skill's valuation-methodologies reference, within the equity-research plugin of Anthropic's anthropics/financial-services repository.